**Q: I figured that registering `create_calendar_event` with the Claude API meant it would get executed for me. Nothing happens. What am I missing?**

In a hand-written agent, execution is your job. Claude returns a `tool_use` block with the tool's `name` and `input`, and your code passes those to a dispatcher, called as `run_tool(block.name, block.input)`. Anthropic's Python tutorial writes it with one branch per tool and hardcoded results:

```python
def run_tool(name, tool_input):
    if name == "create_calendar_event":
        return {
            "event_id": "evt_123",
            "status": "created",
            "title": tool_input["title"],
        }
    if name == "list_calendar_events":
        return {
            "events": [{"title": "Existing meeting", "start": "14:00", "end": "15:00"}]
        }
    return {"error": f"Unknown tool: {name}"}
```

Arguments are read by key, as in `tool_input["title"]`. The last line catches any name that no branch matches and returns an error dict. A real system would call your calendar API inside the branches.